**`gitOperation.commit.branch` on `BashOutput` (TypeScript Agent SDK)**

`gitOperation.commit.branch` is an optional string in `BashOutput`, the result of the `Bash` tool in the TypeScript Agent SDK. Claude Code sets it to the branch named in git's commit summary line. For a commit made on a detached HEAD, Claude Code omits it. The field requires Agent SDK v0.3.227 or later.

```typescript
type BashOutput = {
  // other fields omitted
  gitOperation?: {
    commit?: { sha: string; kind: "committed" | "amended" | "cherry-picked"; branch?: string };
    // push, branch and pr omitted
  };
};
```